**SSE MCP server configuration in the Python Claude Agent SDK**

An SSE server entry in the Python Claude Agent SDK connects your agent to a remote MCP (Model Context Protocol) server over the SSE transport. It has three fields: `type` set to `"sse"`, the server's `url`, and `headers` for authentication.

```python
import os
from claude_agent_sdk import ClaudeAgentOptions

options = ClaudeAgentOptions(
    mcp_servers={
        "remote-api": {
            "type": "sse",
            "url": "https://api.example.com/mcp/sse",
            "headers": {"Authorization": f"Bearer {os.environ['API_TOKEN']}"},
        }
    },
    allowed_tools=["mcp__remote-api__*"],
)
```

The wildcard in `allowed_tools` permits every tool from the server named `remote-api`. TypeScript accepts the same three fields under `mcpServers`.